**Q: I saw "3,500 developers" attached to the Palo Alto Networks story about Claude. So all 3,500 were already using it when the case study came out, correct?**

Not quite. At the time of the Claude Platform case study, Palo Alto Networks had onboarded 2,500 developers to Claude on Google Cloud, and it was ramping up to 3,500 in the coming months. The case study's headline statistic reads "3,500 developers onboarded and ramping up," which combines the two groups into one number. The detailed result separates them: 2,500 was the count already onboarded, and 3,500 was the total that the company expected to reach over the months that followed.